Omar manages a small team about to build a Linux video app on Zoom, and he wants a one-glance comparison of the drawing toolkits to bring to a planning meeting. He also needs to know how the app could push its own picture and sound into a session.

The summary of the Zoom plugin's Linux Video SDK raw data guide, in Anthropic's knowledge-work-plugins repository, rates each option. Qt integration is "Recommended" and GTK integration is "Supported". SDL2 is rated "Best performance", and OpenGL "Maximum performance". The choice matters because the Linux SDK has no Canvas API, so the app must render the raw YUV frames itself. For custom media injection, the summary lists virtual devices; the guide's examples include a virtual camera built on `IZoomVideoSDKVideoSource` and a virtual mic built on `IZoomVideoSDKVirtualAudioMic`.